**How do I clear an `overridden` sandbox status on an SSH host?**

`overridden` means that Claude Code managed settings on the remote host replace your Claude Desktop policy, turn its sandbox off, or loosen it. Edit the host's managed settings in two ways: set `parentSettingsBehavior` to `"merge"`, and remove any `sandbox` values that conflict with your policy. The removal matters because under `"merge"` the host's own values still win where the two differ.

If a policy helper supplies the host's settings, take a different route: add your policy's sandbox settings to what the helper returns. When `sshHostSandboxUnavailable` is `refuse`, also look at `sandbox.excludedCommands`, since entries there can cause the status too.